**Set up auto-connect in the developer portal**

**Set up auto-connect** is a button in Claude's developer portal (claude.ai/directory/manage), next to **Test in your organization** on a listing's **Auto-connect** card. It opens the Enterprise Managed Auth setup at the URL of a published listing that Anthropic hasn't yet marked as supporting the feature. Before clicking it, the builder adds the connector to the organization that owns the listing, then opens that listing in the portal. Testing needs a Team or Enterprise plan.